`rubric` is a mandatory part of the `user.define_outcome` event that launches an outcome-driven session in Claude Managed Agents. Put exactly one such event, rubric included, in the `initial_events` array of the session create request. That single call stands in for creating the session first and sending the outcome event afterwards. Leaving out the `rubric` gets a 400, and so does listing more than one `user.define_outcome`.